**Can I stop Claude Code from spawning a subagent with a SubagentStart hook, or at least give the subagent some instructions up front?**

The first no, the second yes. A `SubagentStart` hook can't block subagent creation. What it can do is return `additionalContext`, a string that Claude Code adds to the subagent's context at the start of its conversation, ahead of its first prompt. Put it inside `hookSpecificOutput` with the event name:

```json
{
  "hookSpecificOutput": {
    "hookEventName": "SubagentStart",
    "additionalContext": "Follow security guidelines for this task"
  }
}
```

This field is available in addition to the JSON output fields that all Claude Code hooks can return.